**Q: What does a math-olympiad verifier's report look like?**

A verifier in the math-olympiad skill (from anthropics/claude-plugins-official) is a fresh agent that attacks a cleaned proof, and it returns one of three verdicts: HOLDS, HOLE FOUND or UNCLEAR. A HOLE FOUND verdict comes with four further fields. These quote the problematic step, name which check fired (or "other"), explain why the step breaks, and say whether it can be fixed. The format is:

```
**Verdict**: HOLDS | HOLE FOUND | UNCLEAR

**If HOLE FOUND**:
- Location: [quote the problematic step]
- Pattern: [which check fired, or "other"]
- Why it breaks: [specific]
- Fixable?: [yes with X / no, fundamental]
```

"Pattern" refers to the skill's numbered failure checks, such as #5 for re-checking a theorem's hypotheses.